**How to track Zoom Video SDK minutes inside a JavaScript app**

The partner-built Zoom plugin in the GitHub repository anthropics/knowledge-work-plugins includes a guide called "Minutes Calculation for Billing". The Zoom Video SDK is billed in participant-minutes, the sum of each participant's session duration. Method 3 in that guide, client-side tracking, counts this figure locally in the SDK application. The guide supplies a sample `UsageTracker` class for React Native/JavaScript and another for Windows/C++. These steps follow the JavaScript version.

1. Record the session start. `onSessionJoin()` sets `this.sessionStart = new Date()`.

2. Record arrivals and departures in a `Map` keyed by `user.id`. A new participant gets a name, the current time as `joinTime` and a null `leaveTime`, which is filled in with the current time on departure.

```javascript
onUserJoin(user) {
  this.participants.set(user.id, {
    name: user.name,
    joinTime: new Date(),
    leaveTime: null
  });
}

onUserLeave(user) {
  const participant = this.participants.get(user.id);
  if (participant) {
    participant.leaveTime = new Date();
  }
}
```

3. Compute the totals. `calculateUsage()` adds up `(endTime - participant.joinTime) / 1000 / 60` for everyone in the map. The end time is `participant.leaveTime || now`, so someone who has not left is counted up to the present moment. The method returns `sessionDuration`, `totalParticipantMinutes` rounded to two decimals, and `participantCount`.

4. Send the numbers to your own backend periodically with `reportUsage()`, which posts the computed usage as JSON to `/api/usage`.

```javascript
async reportUsage() {
  const usage = this.calculateUsage();
  await fetch('/api/usage', {
    method: 'POST',
    headers: { 'Content-Type': 'application/json' },
    body: JSON.stringify(usage)
  });
}
```